**Our eval harness shuffles all jobs into one queue. Does that hurt when the jobs compare Claude effort levels?**

It does, because it makes prompt cache reads hard to compare across settings. In a Claude API effort sweep, where the same sample runs at several values of `output_config.effort`, finish every sample request at one level before you start the next level, and keep the request order stable.

With 30 sample requests and two levels, send requests 1 through 30 at `low`, then 1 through 30 in the same order at `medium`, each level in a separate session. Turn off the shuffle for this job and don't alternate levels. Afterwards, check the cache meters to see whether the runs came out similar.